**We inherited an old Zoom integration that runs as a JWT app. A colleague says that app type is on its way out. True?**

Your colleague is right. According to the authentication guide in the partner-built Zoom plugin, found in Anthropic's knowledge-work-plugins repository, "JWT apps are deprecated." The guide lists JWT as a method for legacy integrations and tells you to migrate to Server-to-Server OAuth. That method is the one it recommends for backend services that don't need user interaction: the app uses an account ID, client ID and client secret to obtain an access token that lasts one hour. For more detail, the guide links to Zoom's migration page at https://developers.zoom.us/docs/internal-apps/jwt-app-migration/.